At the start of term, a university IT technician runs a job that creates Zoom meetings for hundreds of seminars in a tight loop. Partway through, the calls start failing with HTTP 429 Too Many Requests:

```json
{
  "code": 200,
  "message": "You have reached the maximum per-second rate limit for this API."
}
```

The 200 here is Zoom's own error code in the response body, separate from the HTTP status. According to the REST API common-errors reference in the partner-built Zoom plugin for Claude, this response means the rate limit was exceeded, and the solution is exponential backoff: pausing before a retry and lengthening the pause with each attempt. The reference's example waits the seconds given in the `Retry-After` header, or `Math.pow(2, attempt)` seconds when that header is absent, so the technician's job slows down once Zoom refuses a call.